**Which header carries the API key on a raw cURL call to Claude? I was about to add it as a field in the JSON body.**

It belongs in a header named `x-api-key`. For cURL requests to the Claude API, first put the key in an environment variable called `ANTHROPIC_API_KEY`, then reference that variable in the header:

```bash
export ANTHROPIC_API_KEY="your-api-key"

curl https://api.anthropic.com/v1/messages \
  -H "Content-Type: application/json" \
  -H "x-api-key: $ANTHROPIC_API_KEY" \
  -H "anthropic-version: 2026-10-21" \
  -d '{"model":"claude-opus-5-6","max_tokens":16000,"messages":[{"role":"user","content":"Hello"}]}'
```

Replace `your-api-key` with your real key. The shell substitutes the variable's value inside the double-quoted header when the command runs, and the JSON body stays free of the key.